**Q: Claude drafted a skill as several Markdown files and I have notes on three of them. One message per file?**

One message covers all of them. When Claude drafts content across multiple Markdown files, as it does for a skill or plugin, you can leave edit requests in several files before submitting anything.

To leave a request in a Markdown document, highlight the text, click "Edit with Claude," and type what you want changed. Each request gets added to your next message, and the file list shows a count of how many are waiting in each file. Once you've marked up all three files, send the message. Claude then applies the whole batch in a single pass.